Route descriptions at a climbing gym come from a small Python app. Its developer can already get a token from Okta and worries that every call to Claude must now be rewritten around it.

Only the client's construction is different. Workload Identity Federation (WIF) exchanges the Okta token for a short-lived Claude API token, and the Anthropic Python SDK is configured for it through `WorkloadIdentityCredentials`:

```python
import os
import anthropic
from anthropic import WorkloadIdentityCredentials

client = anthropic.Anthropic(
    credentials=WorkloadIdentityCredentials(
        identity_token_provider=fetch_okta_token,
        federation_rule_id=os.environ["ANTHROPIC_FEDERATION_RULE_ID"],
        organization_id=os.environ["ANTHROPIC_ORGANIZATION_ID"],
        service_account_id=os.environ["ANTHROPIC_SERVICE_ACCOUNT_ID"],
        workspace_id=os.environ.get("ANTHROPIC_WORKSPACE_ID"),
    ),
)

message = client.messages.create(
    model="claude-opus-5-6",
    max_tokens=1024,
    messages=[{"role": "user", "content": "Describe a beginner slab route."}],
)
```

`fetch_okta_token` is the app's own function: it takes no arguments, calls Okta's `/v1/token` endpoint and returns the token string. The function itself is passed, without parentheses. After that, the `client.messages.create` request to `claude-opus-5-6` is an ordinary one.